A guessed task ID may be enough to read another requestor's results when an MCP receiver does not tie its tasks to a session or an authentication context. Because of that exposure, a receiver lacking such binding SHOULD state the limitation plainly in its documentation. This disclosure recommendation is part of the task isolation and access control guidance in SEP-1686, the Model Context Protocol Tasks proposal, which was created 2025-10-20 and describes the experimental tasks feature that shipped in the `2025-11-25` specification.